Twenty models can keep information between Claude Managed Agents sessions: `claude-fable-5-2`, `claude-fable-5-1`, `claude-fable-5`, `claude-mythos-5-2`, `claude-mythos-5-1`, `claude-mythos-5`, `claude-mythos-preview`, `claude-opus-5-6`, `claude-opus-5-5`, `claude-opus-5`, `claude-opus-4-8`, `claude-opus-4-7`, `claude-opus-4-6`, `claude-opus-4-5-20251101`, `claude-sonnet-5-6`, `claude-sonnet-5-5`, `claude-sonnet-5`, `claude-sonnet-4-6`, `claude-haiku-5-5` and `claude-haiku-4-5-20251001`. Four platforms offer the capability in beta. On Claude Platform on AWS and Claude Models on Google Cloud (Anthropic managed), self-hosted sessions can't use it; the other two platforms are the Claude API and Amazon Bedrock. The feature is the memory store.